# Decision guide: which plugin command pattern fits?

A Claude Code plugin command is a Markdown file in a plugin's `commands/` directory. Anthropic's plugin-dev plugin includes a command-development skill whose plugin-features reference describes five patterns for such commands. All five examples use `${CLAUDE_PLUGIN_ROOT}`, the variable holding the plugin directory's absolute path. In them, `@` references a file, `!` with backticks runs bash, and `$1` is the first argument.

**Should the settings be the same on every invocation?** Choose a configuration-based command. It loads plugin-specific settings and can add live context such as the current branch.

```markdown
Load configuration: @${CLAUDE_PLUGIN_ROOT}/deploy-config.json
2. Current git branch: !`git branch --show-current`
```

**Is standardized output the goal?** Use template-based generation. The example sets `argument-hint: [component-name]`, loads `@${CLAUDE_PLUGIN_ROOT}/templates/component-docs.md`, and asks for documentation of `$1` that follows the template structure.

**Does the job have several steps?** A multi-script workflow suits complex plugin workflows. With `allowed-tools: Bash(*)`, the example runs `build.sh`, `validate.sh` and `test.sh` from `${CLAUDE_PLUGIN_ROOT}/scripts/` in that order, then asks for the outputs to be reviewed and reported.

**Must behavior differ per environment?** Write an environment-aware command, where the argument selects the file: `argument-hint: [dev|staging|prod]` paired with `@${CLAUDE_PLUGIN_ROOT}/config/$1.json`.

**Does data need to persist?** Plugin data management keeps it inside the plugin directory. The example declares `allowed-tools: Bash(*), Read, Write` and runs:

```markdown
!`mkdir -p ${CLAUDE_PLUGIN_ROOT}/cache && date > ${CLAUDE_PLUGIN_ROOT}/cache/last-run.txt`
```